**Q: How can I try Anthropic's vulnerability find-and-fix workflow without pointing it at my own code yet?**

Use the demo target. Anthropic's guide "Using LLMs to secure source code" (May 27, 2026) says to clone the `defending-code-reference-harness` repository and run this command in Claude Code:

```
/quickstart
```

It walks you through an interactive workflow on a demo target, going from threat modeling to scanning to triage. The repository also includes an autonomous harness, along with a skill that updates the harness for your environment:

```
/customize
```

The guide suggests running the loop on your own code after trying it this way.